EVI, the voice-to-voice AI platform that Hume AI integrated with Claude, saw users conduct over 1 million distinct conversations totaling nearly 2 million minutes of interaction time, according to Anthropic's Hume AI case study. The average conversation lasted 3 minutes, and many conversations extended beyond 30 minutes, the case study reported.